To attach OpenTelemetry trace context to a Model Context Protocol (MCP) tool call, one illustrated approach adds a `_meta` object inside `params`, at the same level as `name` and `arguments` rather than within the tool's arguments:

```json
{"jsonrpc": "2.0", "id": 2, "method": "tools/call", "params": {"name": "get_weather", "arguments": {"location": "New York"}, "_meta": {"traceparent": "00-0af7651916cd43dd8448eb211c80319c-00f067aa0ba902b7-01"}}}
```

Here the `traceparent` key rides along with a `tools/call` request that asks `get_weather` about New York. This request is the non-normative example given in MCP proposal SEP-414, dated 2025-04-25.